# Decision Guide: Should This Claude Code Hook Stay a Command Hook?

The hook migration guide in the plugin-dev toolkit (anthropics/claude-plugins-official) favours prompt hooks, in which an LLM judges written criteria, but names three cases where a command hook, which runs a shell command, should stay. In the snippets below, `$input` holds the hook input and `$file_path` comes from `jq -r '.tool_input.file_path'`.

**Is the validation purely mathematical or deterministic?** Keep the command hook. A size limit is the guide's example:

```bash
size=$(stat -f%z "$file_path" 2>/dev/null || stat -c%s "$file_path" 2>/dev/null)

if [ "$size" -gt 10000000 ]; then
  echo '{"decision": "deny", "reason": "File too large"}' >&2
  exit 2
fi
```

**Does an external tool give a yes/no answer?** Keep the command hook. The guide runs a security scanner on the file and rejects on a nonzero exit status:

```bash
scan_result=$(security-scanner "$file_path")

if [ "$?" -ne 0 ]; then
  echo "Security scan failed: $scan_result" >&2
  exit 2
fi
```

**Must the check be very fast (under 50ms), with simple logic?** Keep the command hook when performance is critical:

```bash
command=$(echo "$input" | jq -r '.tool_input.command')

if [[ "$command" =~ ^(ls|pwd|echo)$ ]]; then
  exit 0  # Safe commands
fi
```

**Does the job need both quick deterministic checks and complex reasoning?** Use the guide's hybrid approach for multi-stage validation, which lists both types in one `"hooks"` array. Its example, under a `PreToolUse` `"Bash"` matcher, pairs the command `bash ${CLAUDE_PLUGIN_ROOT}/scripts/quick-check.sh` (timeout 5) with the prompt "Deep analysis of bash command: $TOOL_INPUT" (timeout 15). The fast deterministic work goes to the script and the complex reasoning goes to the prompt.